**Q: Can the Claude API itself try a second model when the first one refuses, without my code making another call?**

Yes, that feature is server-side fallback. A refusal is a response in which a safety classifier declined the request, and with server-side fallback the API retries on another model inside the one request you sent.

Two limits come with it. The feature is in beta, and you can name only permitted models as the fallback. If those terms don't suit you, the alternatives are client-side fallback, a beta SDK setting in which every retry is another request, or your own retry code for custom logic. Whichever you choose, an answer served by fallback comes from the other model, which might be less capable.